**Workload authorization grants: two launches, two days**

Workload authorization grants belong to agent identity in Claude Managed Agents and shipped in beta twice. The December 8, 2026 launch covered the Claude API: an agent could call an OAuth-protected MCP server as itself, with no secret for you to store, after you requested access at https://claude.com/form/workload-authorization-grants. The December 9, 2026 launch covered self-hosted Managed Agents, where your server could get an OAuth access token for each agent in place of a token that you supply.